A newsroom's fact-checking pipeline puts refused requests in a queue that a worker drains every fifteen minutes, resending each to a second Claude model. The team notices that retries which waited longest in the queue are billed as full cache writes.

The delay explains it. They use fallback credit, a Claude Platform beta enabled with the header `fallback-credit-2026-07-01`. A refusal carries a credit token, and a retry that redeems it has the refused request's cached tokens billed at the fallback model's cache read price. That token expires after 5 minutes. Once it has expired, the retry pays the cache write price for those tokens.

A fifteen-minute schedule can easily miss the window, so the team should retry immediately after the refusal or drain the queue often enough that each retry goes out within 5 minutes. A late retry that gets served at the normal price is never credited afterward.